**How a breakout agent is assembled in the Agent SDK workshop**

Anthropic's Agent SDK workshop (the `anthropics/agent-sdk-workshop` repository, written in Python) includes exercises called breakouts. Each breakout has its own `config.py`, and every one of those files draws on the same menu of pre-built components. A participant builds an agent by naming the components it should have.

Two lists do the selecting. `TOOL_CATEGORIES = [...]` enables groups of related tools, and `SUBAGENTS = [...]` enables helper agents with narrow roles. The tools are defined in `_shared/tool_library.py`, and the sub-agents in `_shared/subagent_library.py`.

Six tool categories are available: `schedule`, `knowledge`, `support`, `ops`, `code` and `memory`. A configuration that enables two of them and one sub-agent looks like this:

```python
TOOL_CATEGORIES = ["support", "knowledge"]
SUBAGENTS = ["summarizer"]
```

Each tool has a short name and a full name. The full name follows the pattern `mcp__<category>__<tool>`, with double underscores between the parts. The `lookup_customer` tool in the `support` category is therefore `mcp__support__lookup_customer` in full.

The settings in `config.py` do not reach the SDK directly. They go to the `_build_options()` function in `_shared/agent_base.py`, which turns them into a `ClaudeAgentOptions` object, and that object is what the SDK receives. The workshop's guided demo has a counterpart, `build_options()` in `01-guided-demo/agent.py`, that follows the same pattern. The guided demo is the flip-a-switch version, and the breakout function generalizes it into assembly from interchangeable parts. Reading the two functions side by side shows how one becomes the other.